Docfarm, a Claude marketplace plugin for hosting and sharing documents, also works on files that already exist. Its listing says it rebuilds static PowerPoint (PPTX) and PDF files into interactive web pages. The rebuilt files are delivered as multi-device links, and the listing states that the upgrade happens right inside the chat with Claude.